`acme-labs/*` is an example of the `owner/*` entry form in a Claude Tag Bundle's repository list. It stands for all repositories in the `acme-labs` GitHub organization that Claude's GitHub App reaches. Coverage is not fixed at the time you add the entry: repositories that the App reaches afterward are included too. Such entries appear in the lists managed by the Claude Tag API, a beta offered only to Claude Enterprise organizations.